Two static credentials are what you supply when the stack does not obtain its own: a server certificate, signed by a certificate authority (CA) you have registered in the Claude Console, and the tunnel token, also taken from the Console. Programmatic access, the recommended method, would instead fetch the token and register a CA certificate automatically. Providing both items yourself is the manual authentication method for MCP tunnels on Claude Platform, the research preview for reaching private Model Context Protocol servers.